A status label in the Claude Console can run ahead of the data. After you select a customer-owned Amazon S3 bucket for a workspace under Enterprise Frontier Safeguards (beta), the change needs time to take effect, yet the bucket's status may already have updated. Don't read it as confirmation that the workspace's Sealed Safety Data is being written to the bucket. The label in question is **Active**, shown in **Storage destinations**.